Sam leaves a long refactoring job running in the terminal over lunch and worries that one question about a dangerous delete will freeze everything until he returns.

Claude Code v2.1.281 and later handle this in `auto` and `bypassPermissions` modes. The terminal's permission prompt for a critical-path removal, such as `rm -rf` on the working directory itself, can show a two-minute countdown. If nobody answers before it runs out, Claude Code denies the command and tells Claude what to do instead. The delete doesn't run, and the unattended session keeps working.

The opposite case is covered too. If Sam is at his desk and needs longer than two minutes to examine the command, he presses any key while the prompt is open. That stops the countdown, and the prompt waits for his answer.